**Q: Want every single PR reviewed by Claude automatically. Which feature?**

GitHub Code Review. Among Claude Code's integrations, it is the option for getting automatic code review on every pull request. It is easy to mix up with the GitHub Actions integration, since both have GitHub in the name, but they are separate options matched to different goals. GitHub Actions, along with GitLab CI/CD, is the best choice for automating pull request reviews and issue triage in CI. When the goal is an automatic review on each pull request, GitHub Code Review is the one to choose.